# The 1-hour cache duration with Message Batches

The 1-hour cache duration is a prompt caching option worth considering with Claude's Message Batches API, which processes groups of Messages requests asynchronously. It can give better cache hit rates when the requests in a batch share context. The longer duration helps because batches can take longer than 5 minutes to process.